Six moments each have their own hook, meaning a part of a plugin that runs when the moment occurs. The start of a session triggers `SessionStart`, a submitted prompt triggers `UserPromptSubmit`, and `PreToolUse` comes before a tool call. When Claude finishes responding, `Stop` runs. `PostCompact` follows the compaction of a conversation, and `SessionEnd` marks the end of a session. These six hooks are included in the Verity by Codacy plugin.